"Quantum Harmonics", an example philosophy in Anthropic's algorithmic-art skill, initializes particles on a grid and gives each a phase value that evolves through sine waves. When particles are near one another their phases interfere: constructive interference creates bright nodes, and destructive interference creates voids. "Recursive Whispers", another example in the same skill, generates branching, tree-like forms with L-systems or recursive subdivision. Each branch is slightly randomized but constrained by golden ratios, and line weights diminish with each recursion level.